A team lead has customized several tools in the computer-use-best-practices demo from anthropics/claude-quickstarts. Now he wants the API to screen screenshots for injected instructions, without discarding that work or moving execution off the machine.

One setting does it. The API's computer-use safety classifiers run only when the request declares the Anthropic-defined computer tool, and `use_hosted_computer_tool` switches the demo to that declaration. He can set `cfg.use_hosted_computer_tool = True` or use the environment variable:

```bash
CU_USE_HOSTED_COMPUTER_TOOL=true python -m computer_use "open TextEdit and type hello world"
```

Only the declaration of the `computer` tool changes. `computer_batch`, `browser`, `bash` and the remaining tools stay explicitly defined, so his edits to them are still what the model sees. Every tool, `computer` included, continues to execute locally.